Attempts are the units that make up a server-side fallback request on the Claude API, where server-side fallback is the form of fallback governed by the request's `fallbacks` field. Every attempt has settings, and those settings resolve according to documented rules. Anthropic's reference also states the rules for the `fallbacks` field itself and describes how the field works alongside other features of the platform.